**If I turn on Remote Control in Claude Code, my session gets moved to Anthropic's servers, right? I'm worried about losing my local tools.**

Nothing moves. With Remote Control, Claude runs locally on your machine from start to finish. What you see in the web or mobile interface is a window into that same local session.

Because the work never leaves your computer, your full local environment remains available to Claude: the filesystem, your MCP servers, your tools, and your project configuration. The option that does run elsewhere is a cloud session, which uses a cloud VM. The trade-off for staying local is that your computer has to remain on and the `claude` process has to keep running.